**Can I give Claude two pictures at once and have it compare them, or is it one image per call?**

One call can carry several. A single Claude API request can hold multiple `image` content blocks, which are the entries in a message's `content` array that carry a picture. Claude analyzes those images jointly, so it can relate one to another.

That joint analysis suits three kinds of work: comparing images, asking what differs between them, and reading a sequence, such as the pages of a document. For a before-and-after pair of product photos, put both `image` blocks in the same `user` message and follow them with your question.